`created_by` on a connector in the Claude Connectors API (beta, Claude Enterprise only) identifies who added it. A member appears as a `user_actor`, whose `name` and `email_address` are null once the person has left the organization or deleted their account. An Admin API key appears as an `api_actor` with an `api_key_id` prefixed `apikey_`. An automated Anthropic process appears as a `system_actor`. The field is null when unknown: for a connector at the URL of one of Anthropic's default connectors added before 2026-07-01 UTC, or, rarely, one added by an account that no longer exists.